**Memo to a product manager: what a deadline on our Claude assistant buys and costs**

You asked whether we can stop customers from waiting indefinitely on the travel assistant we run on the Claude API. We can bound the wait, at a price.

Our earlier tuning lowered effort and changed the model. Levers of that kind shorten the typical task and the p90 (the time nine tasks in ten beat), but they leave the slowest tasks, the p99, unbounded. Limits, retries and hedges address that tail, and we will pick among them after finding out why those tasks run long.

If a limit is the answer, it should count seconds, because a person is waiting. It has two parts. A task timeout is the stop: our code enforces it, invisibly to the model. The elapsed time, shown to the model, is the matching signal that lets it pace itself.

The value will come from our records. For each candidate timeout we count how many past tasks it would have ended and how many of those had been answered correctly. We then place the timeout above what healthy tasks need and run the eval, our scored test set.

Expect two costs. A model under pressure to finish may give worse answers, and every time the timeout fires, a customer gets no answer from that task. The eval run shows how large these costs are.

Please don't look for the gain on the median or p90 charts. A stop placed above healthy tasks seldom moves either figure. We will report the worst case before and after.